# Worked example: offering an administrator-hosted plugin catalog in Claude Desktop

An IT team has five internal plugins. Most employee laptops have no git installed, and the team wants people to use its catalog instead of adding plugins or marketplaces of their own. Devices are configured with JSON rather than MDM profiles.

**Distribution.** Missing git points to the `url` source, which Claude Desktop v1.32352.0 (2026-08-17) added, then as beta, to `allowedPluginMarketplaces[].source`. The team zips each plugin, hosts a `marketplace.json` manifest and lets the app fetch over HTTPS. The `url` field holds the manifest address, while `repo`, `ref` and `path` play no part. The JSON form in that release had four fields per entry in `plugins.marketplaces`: `source`, `url`, `manifestSha256` and `credentialKind`, the last listing `anonymous`, `userGit`, `credentialHelper` and `inferenceCredential`. This host needs no login, so the team picks `anonymous`.

**Digest.** The team records the manifest's SHA-256 in `manifestSha256`, also beta at the time. The app refuses a manifest with any other digest, and the field is required if `installationPreference` is `auto_install` or `required`.

**User additions.** Version 1.37937.0 (2026-08-25) added two booleans. `userPluginMarketplacesEnabled` allows marketplaces that users add, and `userPluginUploadsEnabled` allows plugins that users add. Their JSON names match their MDM names, and both go under `plugins`. The team sets each to `false`.

```json
{
  "plugins": {
    "userPluginMarketplacesEnabled": false,
    "userPluginUploadsEnabled": false,
    "marketplaces": [
      {
        "source": "url",
        "url": "https://plugins.example.com/marketplace.json",
        "manifestSha256": "<SHA-256 of marketplace.json>",
        "credentialKind": "anonymous"
      }
    ]
  }
}
```

The combined file uses keys from both releases, so it targets devices on v1.37937.0 or later.